**Some user messages in a Compliance API remote session transcript have an empty text block with `added_as_context: true`. What is that, and does `false` mean the person typed it?**

Claude's apps add some notes for the assistant to a user's message without showing them to the user. When the server recognizes a `text` block as one of these notes by its exact wording, it withholds the content, returning empty `text` and `added_as_context: true`. Since the match is on wording alone, `true` doesn't prove that an app wrote the block.

Nor does `false` prove human authorship. Other added text, including some of the apps' notes, is exported in full with `added_as_context: false`. On assistant messages the field is always false.